**Q: My company is on a Claude Team plan and I'm a regular member. If I build a remote MCP server, can my coworkers and I just start using it in the Claude app?**

Not until an Owner adds it. On Claude's Team and Enterprise plans, an Owner of the organization adds a remote MCP (Model Context Protocol) server, which is one hosted on the internet, for everyone in that organization. Members can use the server in the Claude app only once that has happened. Talk to an Owner before you start building, since your coworkers' access in the Claude app depends on that step.